**Q: Some of our agent turns run for two hours or more. Which setting raises the sandbox lifetime in self-hosted Claude Managed Agents, and which event tells me that a sandbox was swapped?**

Neither exists. On Kubernetes and Docker Compose, a sandbox stops after about 1 hour, even in the middle of a turn, and no setting changes that limit. Your client also gets no event for the switch.

The turn itself isn't over at that point, because it continues in a new sandbox. The replacement usually starts within about 2 minutes on Docker Compose and 6 minutes on Kubernetes. Plan for a two-hour turn to span more than one sandbox, with only some of the agent's work carrying over.